"Describe the why" is the fourth principle of the `design-handoff` skill in Anthropic's design plugin (GitHub repository anthropics/knowledge-work-plugins). It holds that explaining the reason for a design decision helps developers make good judgment calls. The skill illustrates it with a sample note for a handoff spec: "This collapses on mobile because users primarily use one-handed".